A user interface that hides its reasoning panel at the first blank update may hide text that belongs to the same block. Blank updates and real text can share one streamed thinking block in the Claude API. The panel should also tolerate bursts, since batching makes some chunks of thinking text much bigger than their neighbors. The blank update in question is an empty `thinking_delta` event, and it doesn't mean that the block is empty.